Claude Managed Agents sandboxes in the cloud with `limited` network access were subject to a Claude API change reported on December 15, 2026. The API had started to reject more of the calls made from them. One example was a call that used another organization's API key or token. The errors reached sandboxes in stages, so they did not appear in every sandbox at the same moment.